**Q: How does Claude Code Setup figure out what kind of project I'm working on? Does it guess from the folder name or something?**

It inspects the project's contents. The Claude Code Setup plugin, which recommends Claude Code automations for a codebase, detects the project type by examining three sources of evidence: package.json, the language files, and the directory structure. Once it has identified the type, it generates targeted suggestions based on your specific tech stack. A React project, for example, can lead to a recommendation for Playwright MCP. This detection happens in read-only mode, so your files are not modified along the way.